**How do I revoke access to a Claude chat I shared? One person first, maybe everyone later.**

For a single person, click "Share" on the chat, find them under People with access and remove them. If the "Share" button isn't showing, click the arrow next to the chat's title and select "Share session" or "Share chat" to reach the same dialog.

To end sharing altogether, click "Turn off" in the share dialog. The link stops working for everyone immediately. Deleting the chat has that effect on recipients too, since the shared snapshot is removed and the link no longer works, but you don't need to delete a chat just to stop sharing it.